Code that looks for a mounted file in a Claude Managed Agents session by comparing against the upload's ID will find no match. Two files exist after session creation: the original upload and a copy scoped to the session. In the TypeScript SDK, the original is `uploaded.id`, from the result of `client.beta.files.upload({ file })`. The copy's identifier appears on the session returned by `client.beta.sessions.create()`, as `session.resources[0].file_id` for the first resource, so `session.resources[0].file_id !== uploaded.id`.